Two teammates at a game studio speak their prompts to Claude Code, and both had the microphone cut out today. One was mid-sentence after about a minute. The other had been narrating a level design for a long stretch.

Both use tap mode in Claude Code CLI voice dictation, where `Space` toggles recording, and the footer tells their cases apart:

- `dictation stopped after 1m with no new words` means that no words were recognized for 60 seconds. The first teammate was speaking during that time, so he should try the fixes for the `No speech detected` error.
- `dictation stopped at its 10m limit` means that the recording reached 10 minutes, which is the total limit.

Any words already dictated stay in the prompt unsent. `Enter` sends them, and tapping `Space` at the end of unedited words records more.